**Tool names for diagrams and docs on Miro boards**

Docs on a Miro board are covered by three tools available to Claude: `doc_create`, `doc_get` and `doc_update`. Diagrams are covered by a pair, `diagram_create` and `diagram_get_dsl`. The five tools are part of the Miro connector, the integration on the claude.com marketplace that lets Claude access Miro boards and create new content on them.